`web_search_count` is a numeric field on each row of the Claude API's List User Activity response (`GET /v1/organizations/analytics/users`). It reports the number of web searches performed. The field sits at the top level of the row, beside objects such as `chat_metrics` and `cowork_metrics`. Calling the endpoint requires a Claude Enterprise plan and an API key with the `read:analytics` scope.